**Twelve users, one company, one link**

Imagine twelve people from the same company using your product, each with an individual Claude Platform user profile, and the company wants to pay for their Claude API usage. Linking all twelve profiles isn't possible, since an organization can have just one linked profile. The approach Anthropic recommends is a thirteenth profile, created to represent the company itself, and that is the one you send the company to approve for. This is how per-person products fit Linked billing, which is a beta feature.